**Our company tags files with Microsoft Purview labels. Can we keep Claude away from decks that carry certain ones?**

You can if your organization is on an Enterprise plan, which is where this feature is available. An organization can block Microsoft Purview sensitivity labels in Claude. Once blocking is turned on, Claude for PowerPoint, the add-in that brings Claude into PowerPoint, will not work with a presentation that carries one of the blocked labels. The block also covers attachments: a file you attach in the add-in is not uploaded if it has a blocked label. Presentations whose label Claude cannot read are also refused while blocking is on.